An IT administrator at a game studio is preparing to roll out Claude Code through Google Cloud's Agent Platform (formerly Vertex AI). His manager asks a simple question: if developers use the default Opus model, does anyone besides Google receive what they type?

The answer depends on one confirmation. Claude Opus 5.6, the default Opus model, is classed as a Covered Model. If neither Anthropic nor Google has confirmed that the studio's project can use Opus 5.6 with zero data retention, the project must share that model's prompts and responses with Anthropic. Those shared prompts and responses are kept for a minimum of 30 days.

The administrator therefore finds out whether such a confirmation exists for the project. Without one, he reports that using Claude Opus 5.6 requires sharing its prompts and responses with Anthropic.